A logistics developer wants her agent to query a carrier's shipment tools, but the carrier's tool server is old and she worries it speaks an outdated protocol. A second tool server she needs sits on her company's private network.

Claude Managed Agents, Anthropic's hosted agent harness, connects to remote MCP servers (servers that expose tools to an agent) over HTTP, using the streamable HTTP transport. If the carrier's server only speaks the deprecated SSE transport, it still works, because an automatic fallback handles it. She does not have to wait for the carrier to upgrade.

The internal server takes a different route. Private MCP servers are reached through MCP tunnels, which are a limited research preview. She has to request access before her agent can use a tunnel.